Definely, listed among the Claude marketplace's plugins as structured contract review tools for legal teams, provides five tools for moving around a document's structure and retrieving its text:

```
get_document_table_of_contents
get_containing_section
get_items_in_this_section
fetch_text_by_item_name
get_text_of_this_item
```

The first three names refer to a document's table of contents and its sections, while the last two refer to getting the text of an item.